Anyone looking for a Save button while editing a Claude-built prototype will not find one, since edits are stored the moment they happen. That holds for all three ways of refining a design: direct manual edits on the artboards that hold the screens, comments left for Claude, and requests typed in the conversation. This automatic saving is how Claude Design works.